Idiolect, a Claude marketplace plugin, builds a voice profile from a few things the user has actually written. On the handling of those pieces, its listing makes a direct statement: "Your writing samples stay private." This is the claim made in Idiolect's own listing about the samples used for voice capture.